**Q: I'm new to evaluating AI vendors and I've mostly heard about GDPR. Is that the only law Anthropic looks at when it works out its privacy and security approach, and do customers factor in at all?**

Anthropic looks wider than one regulation. It assesses privacy laws and regulations worldwide when shaping its approach to data privacy and security. Customers do factor in: Anthropic weighs those laws and regulations together with its customers' needs, so the legal picture and the customer picture are part of the same assessment. Anthropic gives this description as its answer on GDPR and related issues, and it applies both inputs in the context of artificial intelligence and large language models.